Pliant is a corporate card and spend management platform. It has a listing in the Claude marketplace, through which users can query and manage their Pliant data directly in Claude. That data covers corporate spend, cards, team and accounting. The access works within the permissions that each user already has in Pliant.